Creating an Enterprise Frontier Safeguards (EFS) workspace through the Claude Platform Admin API means naming your bucket twice and, when you have a customer-managed key, naming the key once. The bucket goes in `safeguards_storage` and `transcripts_storage`, written `safeguardsStorage` and `transcriptsStorage` in Java and PHP, and `SafeguardsStorage` and `TranscriptsStorage` in C# and Go. The key goes in this field:

```text
external_key_id   (Admin API)
externalKeyId     (Java)
externalKeyID     (PHP)
ExternalKeyID     (C#, Go)
```